**Which webhook event tells my Zoom bot that someone is talking to it?**

That is `bot_notification`. According to the Team Chat skill in the partner-built Zoom plugin, part of Anthropic's knowledge-work-plugins repository, the Zoom Chatbot API fires this event in two situations: when a user messages the bot, and when a user runs a slash command. One event therefore covers both ordinary messages and commands. The skill gives its use case as processing commands and integrating an LLM, so a handler that passes user text to Claude belongs under `bot_notification`. Button clicks and form submissions arrive as different events, `interactive_message_actions` and `chat_message.submit` respectively.